Automated reviewers leave a dozen notes on each of Gabriel's pull requests, and he works through them by hand before asking a person to look. He builds dashboards for a shipping company and wants to know which of those notes an agent could take off his plate.

PR Steward, in public beta on Claude's Team and Enterprise plans, works on review bot findings on open GitHub pull requests. What it picks up depends on which bot raised the finding.

For Code Review, another of the Claude Ship agents, PR Steward works on the findings that Code Review marks **Important**. For other review bots, it works on lint findings and bugs.

On Gabriel's pull request, that covers an **Important** finding from Code Review, a lint warning from his team's style bot, and a bug flagged by a third-party reviewer. He should plan to read the remaining notes himself.